**Shell script: Fable 5.2 first, Opus 4.8 as the backup**

*Bash and curl only. Which headers and JSON do I need so that Claude Opus 4.8 steps in when Claude Fable 5.2 declines?*

You need the three usual Messages API headers, one beta header and a `fallbacks` array in the body:

```bash
curl -s https://api.anthropic.com/v1/messages \
  -H "Content-Type: application/json" \
  -H "x-api-key: $ANTHROPIC_API_KEY" \
  -H "anthropic-version: 2026-10-21" \
  -H "anthropic-beta: server-side-fallback-2026-07-01" \
  -d '{
    "model": "claude-fable-5-2",
    "max_tokens": 16000,
    "fallbacks": [{"model": "claude-opus-4-8"}],
    "messages": [{"role": "user", "content": "Hello"}]
  }'
```

Each array entry is an object with a `model` key. Refusal fallbacks are a beta feature, so `anthropic-beta` is required. The parameter is rejected by the Batches API and is unavailable on Amazon Bedrock, Vertex AI and Microsoft Foundry. Still read `stop_reason`, since Opus 4.8 can also refuse.